**Decision guide: which context tools to leave out of a Claude API agent**

The Claude API has first-party support for three ways of managing a long-running agent's context. Compaction summarizes the conversation so far. Tool-result clearing drops old, re-fetchable tool outputs while keeping the record that each call happened. The memory tool lets the agent write to external storage that persists across sessions. Clearing and compaction are configured through `context_management`, which a Claude Cookbook example of March 20, 2026 used with the betas `context-management-2025-06-27` and `compact-2026-01-12`.

Each tool addresses a separate part of the context problem. Stacking them covers more of it, but complexity grows at the same rate: there are more settings to tune and more interactions to trace. Rather than asking whether to run all three, ask which of the three problems your workload has.

**Should every session start fresh?** If so, omit memory. A user-facing chatbot whose conversations are meant to be independent has no use for cross-session persistence, and memory would bring along state you do not want.

**Do sessions end before they near the context limit?** Then omit compaction. Summarizing loses specific details, so a session that never needed the extra room gives up fidelity and gains nothing.

**Must the agent see earlier tool results in full?** In that case, omit clearing. An agent doing cross-document analysis, comparing passages side by side, cannot get back to a cleared result fast enough by re-fetching it, and clearing would only force redundant reads.

Any tool still on your list after these questions should map to a problem you can name, such as large re-fetchable results piling up or work that spans days.